**A coworker told me Claude's prompt caching is text-only and won't work with images or tools. Is that so?**

Your coworker is mistaken. Prompt caching can be used alongside other Claude API features, including tool use and vision, so a request can carry tools or images and still be cached.

Two kinds of change do break the cache. One is changing whether the prompt contains images, for example sending an image in a prompt that previously had none. The other is modifying tool use settings between requests. If an application with tools or images shows unexpected misses, check for those two changes, and watch `cache_creation_input_tokens` and `cache_read_input_tokens` in the response to see what was written and what was read.